**A user's permission got revoked mid-chat and Claude shouldn't have a certain tool anymore. Can I delete it from `tools`?**

Not if you want preserved thinking to keep verifying. The Claude API's prefix check compares the conversation before each replayed `thinking` block with what was recorded, and removing a definition from the `tools` array is the break `tool_set_changed`.

Leave the definition where it is and withdraw the tool by sending a `tool_removal` block. That block depends on mid-conversation `role: "system"` messages, so it is unavailable on models that don't accept them, such as Claude Sonnet 5. The model may still call the withdrawn tool. If it does, have your harness answer with an ordinary "not available" error.